An accounting software vendor runs invoice-matching agents whose sessions can take a while. Before upgrading self-hosted Claude Managed Agents, the on-call engineer usually waits ten minutes and hopes everything has finished.

A direct check replaces the guess. First, stop clients from sending messages. Then open a second terminal that points to your own server and list the running sessions:

```bash
ant beta:sessions list --status running
```

Run the command until no session is running. If one session doesn't finish, interrupt its agent.

This is the first step of stopping work on both Kubernetes and Docker Compose, ahead of stopping the sandboxes. The second terminal is separate from the one used for `kubectl` or Compose commands. The separation matters on Docker Compose, where the Compose terminal has `ANTHROPIC_BASE_URL`, `ANTHROPIC_API_KEY`, and `ANTHROPIC_AUTH_TOKEN` unset.